**Hi! Our team's API keys have vague labels and I'd like to give them longer, descriptive ones through the Claude API. Are there limits on what I can call them?**

Renaming goes through the `name` body parameter of the Update API Key endpoint, `POST /v1/organizations/api_keys/{api_key_id}`. Its value is a string with a minimum length of 1 and a maximum length of 500, so an empty string is too short and anything beyond 500 is too long. The parameter is optional and also accepts null.

A rename request for one key:

```bash
curl https://api.anthropic.com/v1/organizations/api_keys/$API_KEY_ID \
    -H 'Content-Type: application/json' \
    -H 'anthropic-version: 2026-10-21' \
    -H "Authorization: Bearer $ANTHROPIC_API_KEY" \
    -d '{"name": "Search team nightly batch key"}'
```